**Q: If I forget the `/mnt/memory` prep on a Mac that hosts a Claude Managed Agents worker, I'll get an error event on the session telling me so, correct?**

No error event appears. Without the macOS setup, the self-hosted worker can't create the directory for a memory store, so it fails the work item that it claimed for the session. The session then stays idle.

When a session with memory stores sits idle on a Mac host, check the setup:

```bash
ls -ld /mnt /mnt/memory
```

On a prepared Mac, the first line ends with `/mnt -> System/Volumes/Data/mnt`, and the second shows the worker's user as the owner. The feature is in beta on the Claude API.